The `--session <n>` mode of the flashcards skill in Anthropic's law-student plugin runs a focused session of N cards. It applies when a student says something like "let's do 5 cards on Contracts" or runs:

```
/law-student:session Contracts 5 --flashcards
```

If `study-plan.yaml` exists, the skill reads that subject's `session_history`, the log of earlier sessions. Cards previously marked wrong come first, then due cards, then new cards, and they are run one at a time using the `--drill` flow of question, answer and self-assessment.